A warehouse supervisor was skeptical about therapy. Before spending time and money, he wanted some sense of whether people who use a service like this feel it helps. Rula's listing on the Claude marketplace, which presents its connector for finding mental health providers who take a user's insurance, offers one number: Rula claims that 95% of patients report making progress on the issues that brought them to Rula. The figure is Rula's own claim and reflects what patients report about themselves. The listing also attaches a caution: "Results may vary based on the patient, provider, and individual patient conditions." For the supervisor, the 95% describes what Rula says its patients report, and it does not promise any particular outcome for him.